**Every Monday I paste basically the same request to @Claude in our channel, and honestly I forget about half the time. Is there a better way to do this in Claude Tag?**

Yes, turn that request into a routine. In Claude Tag, a routine is work that Claude repeats on a schedule you choose, so nobody has to ask each time. It suits jobs that should happen continuously, such as a weekly report assembled from your team's tools, or a daily check that speaks up only when something needs attention. You describe the task and its timing once, and it then runs without you, which replaces tagging Claude for the same thing week after week. Your Monday request is a good first candidate: send it once with the day and time included.